**Do I really need two calls to start a Claude Managed Agents session working?**

*New to this. My code creates a session and then sends the first user message in a second request. Can I merge them?*

Yes. Since July 22, 2026, `POST /v1/sessions` has taken an `initial_events` parameter that seeds the new session with events. The list holds up to 50 events, and the accepted types are `user.message` and `user.define_outcome`. If the list contains at least one event, the agent loop starts as part of that same create call. Your first message can therefore travel with session creation, and the separate send-events request is no longer needed to get the Claude Managed Agents session going.